**Q: Is the practice profile from the commercial-legal plugin meant to be something our lawyers read and edit, rather than a settings file for the software?**

Yes. The cold-start-interview skill in Anthropic's claude-for-legal repository describes the practice profile as a document about the team that they will read and edit, and says "it is not a config file." For that reason it tells Claude to use the team's own words where possible.

The skill also sets a step before writing: Claude is to re-read any documents shared during Parts 2, 3 and 4 of the interview, namely the playbook, escalation matrix, templates and signed agreements, instead of relying on memory from earlier in the conversation.